A language-tutoring startup keeps a spreadsheet in which one engineer pastes token counts from application logs and multiplies them by prices typed in by hand. Two services never log their counts, so the monthly total is always a guess.

The Usage and Cost Analytics API on Claude Platform replaces that spreadsheet. Its job is tracking token usage and costs for an organization, which are exactly the two numbers the engineer has been reconstructing. It serves both Claude Console organizations and Claude Enterprise organizations.

The choice follows from the kind of data wanted. Product analytics, such as Claude Code sessions or who is active in chat, belong to other APIs, while token consumption and its cost belong here. If the startup is a Claude Enterprise organization, an Analytics API key created in claude.ai, which carries the `read:analytics` scope, works with this API.